Missing dependencies, failed check commands and syntax-only passes can all leave a code change untested. This wording closes those gaps:

```text
A syntax-only check, or a check command that failed to start, does not count; if all that is missing is the project's declared dependencies, install them with its own package manager and lockfile (for example, npm install or pip install -r requirements.txt), never through sudo or the system package manager, unless told not to. Only if no real check can run here, say which one you did not run and why instead of reporting the change as done.
```

It forms the second part of the verification paragraph recommended for the system prompt of coding agents built on Claude Sonnet 5.5, following an instruction to run a real check before reporting a change done.